**Q: Did Hebbia come up with its prompt generator entirely on its own?**

Not entirely. In the Claude customer case study, Hebbia's prompt generator is described as "largely inspired by the Anthropic prompt generator." It is an example of Hebbia's meta-prompting, the practice of writing prompts that generate other prompts so that suitable ones are produced automatically for different analysis tasks. The effect for people using Hebbia, according to the case study, is that they do not need to master prompt engineering themselves.